Stage 5 of the canva-creator skill (Anthropic's small-business plugin) handles HubSpot staging and the email handoff. Social posts are staged in HubSpot, but email content is not. For each email row, Claude shows the approved subject, preheader and body inline, grouped by send date. The owner then copies that text into their email tool, with HubSpot Marketing Email, Mailchimp, Gmail and M365 named as options.